Labeled examples, meaning support tickets tagged with their correct class, are needed only in small numbers when Claude is the classifier: a few dozen let its pre-trained model sort tickets effectively. Later changes are easy as well, since Claude adapts to added classes or revised class definitions without extensive relabeling of training data. Traditional machine learning (ML) differs on both counts. It demands massive labeled datasets at the outset, and altering an established approach is laborious and data-intensive.